# Worked example: an inventory of Claude Tag Bundles

Suppose a team wants two Terraform outputs: a map of every Claude Tag Bundle by identifier, and a list of the Bundles that lack a description. The `anthropic_beta_claude_tag_bundles` data source, part of the public beta Anthropic Terraform provider, supplies the data for both.

```hcl
data "anthropic_beta_claude_tag_bundles" "inventory" {
  max_items = 0
}

output "bundles_by_id" {
  value = {
    for b in data.anthropic_beta_claude_tag_bundles.inventory.items :
    b.id => {
      name    = b.display_name
      created = b.created_at
      changed = b.updated_at
    }
  }
}

output "undescribed_bundles" {
  value = [
    for b in data.anthropic_beta_claude_tag_bundles.inventory.items :
    b.display_name if b.description == null
  ]
}
```

An inventory has to be complete, which explains `max_items = 0`. That argument, a Number, limits how many items are fetched, and a value of 0 fetches all of them. Omitting the line has the same effect. The only other argument, `betas`, is also optional and is left out here.

The first output keys its map on `id`, the Bundle's identifier, so each key begins with `capp_`. It reads `display_name` with no null check, because a Bundle's name is always set. `created_at` gives the time the Bundle was created, while `updated_at` gives the time of its most recent change.

The second output tests `description`, which says what a Bundle is for and is null when the Bundle has none.

Together the outputs touch five of the six attributes that each entry in `items` has. The sixth is `instructions`. All six are read-only Strings.